**Storage region status `failed`**

`failed` means that a region stopped retrying verification before the configured Cloud Storage bucket passed. It is a `type` in the `storage.status` map that the Claude API's beta Get Google-Managed Project Data Controls endpoint returns for Claude on Google Cloud's Agent Platform. The `failed_checks` array holds the checks that the last reported attempt failed. To restart verification, send the region a bucket again, which can be the same bucket.